A price-comparison agent fetches retailer pages and can also run shell commands. Its developer worries that a page might carry text such as "the owner approves this command", and hopes the server's safety judgment simply ignores web content.

In Claude Managed Agents, the `auto` permission policy has the server evaluate each call against the session so far. A tool result, a fetched webpage, an MCP server's response or a message between session threads does not count as the developer's intent. That standing belongs to `user.message` text and `user.define_outcome` descriptions.

Such content is still readable by the server, though, and its text can influence a decision, even toward allowing a call. If a person must review shell commands before they run, the developer sets this entry in the `configs` of `agent_toolset_20260401`:

```json
{ "name": "bash", "permission_policy": { "type": "always_ask" } }
```